A Java developer at a property-management software firm has registered the company's Google Cloud bucket without touching any headers. Next she wants to link the bucket to a workspace, and she assumes that the library will handle this call identically.

It handles one thing differently. She is configuring customer-owned storage in Enterprise Frontier Safeguards (EFS), a beta feature that keeps a workspace's Sealed Safety Data in your own bucket. Attaching or detaching the storage is a workspace request that sets `inference_data_privacy`. On those requests, the Anthropic Java SDK doesn't send the EFS beta header, so she must pass `efs-2026-10-01` to the SDK herself.

Registration needed nothing extra because the SDK adds `anthropic-beta: efs-2026-10-01` on External Storage requests, which deal with Anthropic's record of the bucket. The Python, TypeScript, C#, Go, PHP, Ruby and Rust SDKs follow the same split.